Anthropic's case study of the manga startup Orange describes a massive translation bottleneck in the manga industry. It states that only 2% of Japanese manga gets officially translated, while demand grows with the rising popularity of anime. It attributes the difficulty to the complexity of manga, which combines cultural context, visuals, text and specialized expressions and so makes translation challenging and time-consuming.